**Full file or body only: two ways to deliver an activated Agent Skill**

"Full file" and "body only" are the two options for what the model receives when an Agent Skill is activated. A skill is defined in a `SKILL.md` file, which has YAML frontmatter and a markdown body of instructions. With the full-file option, the model sees the entire `SKILL.md`, frontmatter included. With the body-only option, the agent's harness removes the frontmatter and passes along just the markdown instructions. Both approaches work in practice.